Every morning, a lab technician on a Linux workstation has to sign in to the same connected tool again, although he signed in the day before and only quit the app overnight.

Claude Desktop on third-party (3P) normally stores OAuth tokens in the application-data directory, encrypted with the operating system's secure storage: Keychain on macOS, DPAPI on Windows, GNOME Keyring or KWallet on Linux. This covers in-app Google sign-in and MCP servers with `oauth: true` in `managedMcpServers` or in an `org-plugins/` plugin. On Linux without an unlocked keyring, version 20.10192.0 or later keeps these tokens only in memory until the user quits, which matches his symptom, so he should check whether his keyring is unlocked. Version 20.12914.0 or later does the same on a Mac whose keychain can't be opened, and on Windows while secure storage isn't available.